**The `default` and `slack_default` levels**

`default` and `slack_default` are two of the six settings levels nested under `items.sources.model` and `items.sources.reply_mode`, the objects that tell where a channel's setting comes from in the `anthropic_beta_claude_tag_slack_channels` data source of the Anthropic Terraform provider (public beta). Their nested schemas list no attributes. That sets them apart from `slack_channel`, `slack_parent_channel`, `slack_grid_channel` and `slack_workspace`, which each carry identifiers.

```text
items.sources.model.default
items.sources.model.slack_default
items.sources.reply_mode.default
items.sources.reply_mode.slack_default
```